**Coming from another agent framework where you attach files after starting a run. In Claude Managed Agents with Go, which comes first, the session or the upload?**

To mount a file when the session is created, upload first. The Anthropic Go SDK splits the job in two. `client.Beta.Files.Upload` stores the file and returns an object carrying an `ID`. You then put that `file.ID` into the `Resources` field of `anthropic.BetaSessionNewParams`, and `client.Beta.Sessions.New` creates the session with the file mounted.

```go
file, err := client.Beta.Files.Upload(ctx, anthropic.BetaFileUploadParams{File: csvFile})
if err != nil {
    panic(err)
}
session, err := client.Beta.Sessions.New(ctx, anthropic.BetaSessionNewParams{
    Agent:         anthropic.BetaSessionNewParamsAgentUnion{OfString: anthropic.String(agent.ID)},
    EnvironmentID: environment.ID,
    Resources: []anthropic.BetaSessionNewParamsResourceUnion{{
        OfFile: &anthropic.BetaManagedAgentsFileResourceParams{FileID: file.ID, MountPath: anthropic.String("/data.csv")},
    }},
})
```

Here `csvFile` is an open file, and the agent and environment already exist. Attaching to a session that is already open is also possible, through `client.Beta.Sessions.Resources.Add`, and that call needs the uploaded file's ID as well.